Claude, when given an uploaded spreadsheet, reads the formulas along with any documentation already in the file, such as a Legend tab or cell comments, and explains what it finds. It can also annotate the spreadsheet itself. The cell comments that Claude adds explain complex formulas, document assumptions, and flag logic that was unclear before. The user ends up with two results: an explanation of the model and a marked-up file to reference later.